**Reviewing a pull request for our Claude Managed Agents setup. The author approved `example.com` for `web_search` and, on that same entry, excluded `ads.example.com`. Will that deploy?**

It won't. A `web_search` or `web_fetch` entry in the agent toolset's `configs` array takes one kind of domain list. With `allowed_domains`, the named hosts are the only ones the tool can reach. With `blocked_domains`, the named hosts are the ones it cannot reach. Put both fields on a single entry and the API answers with a 400 `invalid_request_error` whose message includes `Only one of allowed_domains or blocked_domains may be set.`

Ask the author to pick one field per entry. The choice is made per tool, so `web_search` can use `allowed_domains` while `web_fetch` uses `blocked_domains`.